**Device Background and Drug Background compared**

Protocols drafted by the clinical-trial-protocol skill, part of the healthcare plugin in Anthropic's anthropics/healthcare repository, share a five-part Background (Section 2.2). Subsections A (Disease/Condition Overview), B (Current Standard of Care), D (Rationale for Current Study Intervention) and E (Similar Clinical Trials and Lessons Learned) appear in every protocol. Subsection C depends on the intervention: devices get a Device Background, while drugs and biologics get a Drug Background. Citations and NCT numbers (trial registry identifiers) come from the clinical research the skill performed in Step 1.

| | Device Background | Drug Background |
|---|---|---|
| Number of parts | Four | Five |
| C1 | Device description: size, materials, components, principle of operation, intended use per proposed labeling, Instructions for Use summary | Drug description: chemical, generic and trade names, class, structure, formulation |
| C2 | Regulatory classification | Mechanism of action: biological target; agonist, antagonist or inhibitor; downstream effects; link to disease pathophysiology |
| C3 | Predicate device(s), only on the 510(k) pathway | Pharmacology |
| C4 | Clinical experience with predicate or similar devices | Nonclinical studies |
| C5 | None | Prior clinical experience |

Both versions end with human evidence, but they gather different kinds. The device version cites three to five published studies from Step 1 and adds real-world experience from registry data and post-market surveillance. It reports efficacy and safety outcomes, adverse event rates and device complications, and names the evidence gaps the new study addresses.

The drug version traces the product's own clinical history. It covers Phase 1 work (first-in-human studies, dose escalation, the maximum tolerated dose or recommended Phase 2 dose, safety, and pharmacokinetics and pharmacodynamics), any Phase 2 studies with their indications, efficacy signals and safety in the target population, any approved indications, and ongoing trials in other indications listed by NCT number.